**Q: From a model-safety angle, what reason does AstraZeneca give for trusting Claude in R&D?**

AstraZeneca points to interpretability. In its testimonial on Anthropic's Claude for Life Science Teams page, the company said: "Claude's commitment to mechanistic interpretability provides a safe, secure, and steerable model to empower our science-first approach." The remark follows a broader statement that AI is a defining force reshaping how AstraZeneca operates across R&D end-to-end. Through AI-powered R&D, AstraZeneca said, it can derive deeper biological insights that help it push the boundaries of science to deliver life-changing medicines, and it named novel approaches for patient selection as one example.